**Q: How do I keep the "linked" column in my users table in sync with Sign in with Claude? I'd like it to flip the moment someone's link goes away.**

It can't flip at that moment, because Anthropic doesn't notify your app when a sign-in connection ends. A sign-in connection is the lasting link that Sign in with Claude (beta) creates when a user approves offline access. Your signal comes later: the next token refresh for that user returns `invalid_grant`. Update the column in that error path, treat the user as signed out, and have them sign in again with offline access. Read the flag as "needs a new sign-in" rather than "unlinked", since an expired or replaced refresh token returns the same error.